Lucía wants Claude Code to reason carefully in her firmware repository whichever model she picks. She added one line to her user settings file, but her Opus 5.5 sessions ignore it.

The key she wants is a top-level `effortLevel`, which sets a default effort level (how much Claude reasons) for every model:

```json
{
  "effortLevel": "high"
}
```

Location is her problem. In the user settings file, Claude Code ignores a top-level `effortLevel` key for Opus 5.5, Sonnet 5.5, Haiku 5.5, Fable 5.2 and newer models. For the default to cover every model, the key belongs in project, local or managed settings, or in the settings passed with the `--settings` flag. Moving it to her project settings fits a single repository.